Receipts and invoices that arrive by email can fill a persistent record of income and expenses in the design proposed for the anthropics/claude-agent-sdk-demos email agent. A listener, `finance-email-tracker.ts`, extracts the data automatically into state that begins as `{ expenses: [], income: [], categories: {}, monthlyTotals: {} }`. Actions add an expense manually, re-categorize an existing one, or export to CSV, while a spending chart, a category pie chart and a transaction table display the data. The UI State and Components Specification, a design spec with TypeScript examples, calls this the Financial Dashboard, with state ID `financial_dashboard`.